A new organization, rather than the current one, is the right home when both Legacy Zero Data Retention (ZDR) and a Business Associate Agreement (BAA) with Anthropic are in place at a company. The existing organization should never be confirmed as free of protected health information (PHI), whether in the Verification Portal (Anthropic's program application site) or by way of the account team. That is how a company in this position approaches Enterprise Frontier Safeguards (EFS), currently in beta.